**We never signed up for EFS or told Anthropic anything about PHI, yet as org admin I see no HIPAA card in the Claude Console. Who do I ask?**

Go to the Anthropic sales team (https://claude.com/contact-sales). The Claude Console hides the **HIPAA compliance** card when a company has confirmed that the organization doesn't process protected health information (PHI), a confirmation made to get Enterprise Frontier Safeguards (EFS). When the card is missing for any other reason, sales is the contact: Anthropic executes the Business Associate Agreement (BAA) and enables HIPAA readiness for your organization, a permanent change.

A card that's visible but has its **Enable** button disabled goes elsewhere. In that case, contact Anthropic support (https://support.claude.com) or your account team.